**Q: If I connect my work account, can Claude start changing things in Microsoft 365 right away?**

Only if your admin has allowed it. For a work or school account, Claude's Microsoft 365 connector is read-only unless an admin has enabled write tools, which are the tools for actions such as sending email, updating your calendar, creating files, or sending Teams messages. Without them, Claude can still search and analyze your data. With them, every action stays within your existing Microsoft 365 permissions. One limit holds in both cases: Claude can't change Teams settings or permissions, whether or not write tools are enabled.